**Preventing users from skipping the switch to your organization**

Administrators who want Claude Desktop users to land on the Enterprise Admin Console configuration might reach for `deploymentMode` or `disableDeploymentModeChooser`. In a managed profile with only app-behavior keys, those keys work against the goal: `3p`, `1p` or `true` makes the profile the whole configuration and ends the device's use of the console. The right approach keeps the profile as it is and turns on **Require this organization in Claude Desktop** at **Organization settings > Desktop 3P > Connection**, so the **Switch and restart** prompt can't be dismissed.